**Q: Where exactly does a late async tool result go when I'm continuing a Messages API message thread, and can I assume it goes through?**

Place the late result, meaning the outcome of an async tool call delivered on a later request, in the first message of the continue request. Within that message it comes ahead of any text. The continue request is the one that sends `"thread": {"type": "continue", "previous_message_id": "<previous response id>"}` with the beta header `message-threads-2026-08-12`.

Don't assume success. Every continue request that delivers a late result can come back as a 404 with `error.details.error_code` set to `thread_not_found`, even when the thread handled a request moments ago. Wrap each such send in handling that replays the full conversation from your own copy in a new create request, with the result included.